**Q: Is there a Claude plugin for building notifications with Knock?**

Yes. The Claude plugin marketplace on claude.com lists a plugin named Knock, described as "Skills and MCP tools for building notifications with Knock." It has two kinds of parts. One is an MCP (Model Context Protocol) connection, also named Knock, which connects to mcp.knock.app. The other is a set of seven skills, such as knock-setup, knock-cli and knock-notification-best-practices, each covering one area of notification work. The listing is at https://claude.com/marketplace/plugins/knock and has an "Add to Claude" link.